**Cache ordering in Claude API requests**

Cache ordering refers to the fixed sequence in which Claude processes the components of a request: tools first, then the system prompt, then messages. The order matters for prompt caching because a cache breakpoint (a block marked with `cache_control`) caches the work up to and including its position. A breakpoint on Tool 3, the last of three tools, sits above the system prompt and messages, so it covers Tool 1 to Tool 3. Knowing the sequence helps in placing breakpoints effectively.